One security incident almost always costs more than paying a provider to run the database, authentication and email, Anthropic says. When that provider has its own security team, the work of patching those systems moves to it. On these grounds, Anthropic's article "Preparing your security program for AI-accelerated offense" tells small organizations, solo developers and open-source maintainers who lack a security team to choose managed services over self-hosting.